**The ZDR lockdown for Claude Platform on AWS has to go "alongside an Allow policy." Which one am I supposed to pick?**

The Zero Data Retention (ZDR) lockdown denies `CreateBatchInference` and `CreateFile` and grants nothing, so pair it with either of these:

1. The AWS managed policy `AnthropicInferenceAccess`. It applies to `Resource: "*"`, and its `Get*` and `List*` wildcards give read access to content in every workspace.
2. A custom policy for synchronous inference on one workspace:

```json
{
  "Effect": "Allow",
  "Action": [
    "aws-external-anthropic:CreateInference",
    "aws-external-anthropic:CountTokens",
    "aws-external-anthropic:GetModel",
    "aws-external-anthropic:ListModels",
    "aws-external-anthropic:GetWorkspace"
  ],
  "Resource": "arn:aws:aws-external-anthropic:us-west-2:123456789012:workspace/wrkspc_01AbCdEf23GhIj"
}
```

That custom statement assumes AWS SigV4 authentication. A principal using an API key also needs a separate Allow for `aws-external-anthropic:CallWithBearerToken` with `Resource: "*"`.